**Updating a firewall list for Claude Code downloads**

A network administrator at an engineering firm maintains the list of sites that office machines can reach. In late April 2026, developers reported that installing Claude Code failed, although the Google storage address she had approved earlier was still on the list.

The download location had moved. In Claude Code 2.1.116, released April 20, 2026, both Claude Code and its installer switched to this address:

```text
https://downloads.claude.ai/claude-code-releases
```

It replaced the earlier one:

```text
https://storage.googleapis.com/claude-code-dist-86c565f3-f756-42ad-8dfa-d59b1c096819/claude-code-releases
```

She adds `downloads.claude.ai` to her firewall's allowed hosts, since an entry for `storage.googleapis.com` does not cover the new host. She also searches her internal setup scripts for the old URL and updates any that reference it.